A project manager notices that Claude keeps referring to a launch date the team moved weeks ago. He suspects Claude saved the old date somewhere and thinks he needs an administrator to find and fix it.

With Claude Tag, Claude working in Slack, each channel has its own notes, which Claude reads while working there. He can see what that memory holds by asking in the channel:

```
@Claude what do you remember about this channel?
```

No admin is needed for the correction. Anyone in the channel can correct or remove entries, so he can fix the outdated date or remove it himself. Because memory accumulates for the team and not for one person, the corrected note is what Claude reads when his colleagues work with it in that channel.